**Summarizing or questioning a document on Amazon Bedrock**

An application might need to condense a long report, examine a document, or answer a user's questions about its contents. When the file is a PDF and the application calls Claude through Amazon Bedrock, the feature that fits is Claude's PDF support. Reading a PDF is no harder for Claude than handling an image, so summarization, document analysis, and question-answering workflows can be built by passing the PDF itself to the model.